**Worked example: reading an approved supplier-caused flag**

The claude-for-manufacturing plugin's supplier-caused flag passes from `root-cause-capa` to `supplier-quote-request`. These fields come from the contract's example, a determination that leads but is not uncontested:

```yaml
determination: supplier_caused
confidence: medium
is_leading_candidate: true
competing_candidates:
  - "Tool wear on cell B, ranked second. Supported by the tool-change interval; contradicted by the same tooling running 4402 in spec that week."
  - "Operator print revision, ranked third. No evidence of uncontrolled prints in circulation."
recurrence: recurrence_prior_capa_failed
escape_occurred: true
approved_by: "Priya Raman, Quality Manager"
approved_at: 2026-09-08T11:40:00-04:00
approval_state: approved
```

The last three lines implement rule 8, on approval. `approved_by` (string or null) names the human owner who confirmed the determination, and `approved_at` is a timestamp with zone or null. Both are required to act. `approval_state` is a required enum whose values are `draft`, `approved` and `rejected`.

`competing_candidates` lists two rival causes with their standing. The field is required because leading among three near-equals differs from being clearly ahead, and the buyer should know which situation this is.

Confidence here is `medium` and the supplier cause ranked first. Had `confidence` been `low`, or `is_leading_candidate` false, `supplier-quote-request` would degrade: it would proceed as an exploratory alternate-source search, labeled that way, and not as a response to an established supplier failure.

Two values alter urgency. `recurrence_prior_capa_failed` marks a recurrence after a closed CAPA (corrective and preventive action), a materially more serious finding than a first occurrence. `escape_occurred: true` means a customer already has parts.